**Our Claude Code self-hosted runners already clone with their own credentials. A teammate says Anthropic's git proxy is mandatory anyway. True?**

No, your teammate is mistaken. A Claude Code self-hosted runner that reaches your git host with its own credentials doesn't need the Anthropic git proxy. The proxy is an opt-in feature in which Anthropic serves git for sessions, so that the runner image carries no git credentials for them.

Using your own credentials also has wider reach: the runner's git works with any git host, while the proxy serves a session only when all of its repositories are on github.com. Self-hosted environments are in public beta on Team and Enterprise plans.